**Which per-run limits are fatal and which one only slows things down**

Not every limit kills a workflow run in Claude Managed Agents (beta). When 64 threads are busy at the same time (a number the API doesn't guarantee), the run survives and simply waits for a thread to finish before creating the next. Two other limits do terminate it. Outliving the allotted time closes the run with `timeout_error`, and asking for an agent beyond the 1,000th closes it with `thread_limit_error`.